**Credential, seat and tier, and configuration events in the Claude for Government Compliance API**

Credentials, Seats and tiers, and Configuration are three of the event categories in the Claude for Government Compliance API, the read-only feed of administrative audit events. Credentials covers types such as `api_key.created` and `api_key.revoked`. Seats and tiers covers types such as `seat_allocation.set`, `seat_allocation.tier_assigned`, `seat_tier.created`, and `seat_tier.updated`. Configuration covers types such as `org_config.capabilities_set`. None of these lists is closed, because new types may be added later.